An older feature in a note-taking app for sales teams still calls Claude through OpenAI SDK compatibility. Wanting each call tied to the right customer, a developer added `user_profile_id` to the JSON body of `/v1/chat/completions`. The calls remained unattributed.

On that endpoint, the Claude API ignores `user_profile_id` in the request body. The user profile ID, the `uprof_` value that identifies one end customer, has to travel in the header:

```text
anthropic-user-profile-id: uprof_011CZkZCu8hGbp5mYRQgUmz9
```

This is the same header that Messages API requests carry, and it is sent the same way on token counting and Message Batches requests. So the app's pre-send token check and its bulk summarizing job need it too. With Message Batches, the header covers every request in the batch, which means only one end customer's requests belong in each.